**Does your self-hosted Claude Managed Agents upgrade need extra steps?**

Running database schema migrations under a separate database role adds work to a self-hosted Claude Managed Agents upgrade on both Kubernetes and Docker Compose. Other features do so on a single platform. A Compose stack is affected if it uses agent identity. A Kubernetes deployment is affected if it uses the Files API, the egress gateway, or a sandbox image of its own. In each of these cases, follow Anthropic's steps for customized deployments.